**`platform_spend_limit_deleted`**

`platform_spend_limit_deleted` is an activity type in Anthropic's Compliance API. It records that an org-level spend limit was removed, and it is returned by `GET /v1/compliance/activities` as a `PlatformSpendLimitDeleted` object. The object includes an `actor`. It can also carry `spend_limit_id` (the UUID of the deleted limit), `tagged_spend_limit_id` and `request_source`, all of which are optional and nullable.